**Model access across multiple custom roles (Claude Enterprise)**

Model access on Claude Enterprise plans is additive across a member's custom roles, and effort limits take the highest cap that any role allows. This applies to members whose role is "Custom." Haiku models are always available and can't be disabled. The model router (beta), if turned on, overrides model access and effort limits for Haiku 5.5, Sonnet 5.5, and Opus 5.5 in the unified Claude experience for members who have Auto.